**Q: What kinds of examples are in anthropics/skills, and how is each one packaged?**

The skills in Anthropic's anthropics/skills GitHub repository are there to demonstrate what is possible with Claude's skills system, and they cover three broad areas. Creative applications include art, music and design. Technical tasks include testing web apps and MCP server generation. Enterprise workflows include communications and branding.

As for packaging, every skill is self-contained in its own folder. Inside that folder is a file named `SKILL.md`, which holds the instructions and metadata that Claude uses. The README suggests browsing the skills to get inspiration for your own or to understand different patterns and approaches.